**My Apify Actor is misbehaving after a change I made. Am I right that apify-actor-development covers fixing existing Actors, and isn't limited to new ones?**

Yes. In the Apify plugin for Claude, the `apify-actor-development` skill is for developing, debugging and deploying Apify Actors, the serverless cloud programs used for web scraping, automation and data processing. The plugin listing says to use it in three situations: when creating new Actors, when modifying existing ones, and when troubleshooting them. An Actor that broke after an edit falls under the last two, so this is the matching skill, and it also covers deploying the Actor once it is fixed.